**Gaining a new scope without losing the old ones**

Amara is testing an MCP server for a library catalogue. Her token lets her read records, but a tool that edits them is refused for lack of permission. She worries that signing in again for edit rights will cost her the read access she already holds.

The MCP Inspector covers this with step-up authorization, which applies when a request needs scopes (named permissions) that the current token doesn't carry. The server signals it with `403 insufficient_scope`. The Inspector then re-authorizes for the union of the scopes already held and the scopes now required, without dropping the connection. Amara's new token covers everything the old one did plus the newly required scopes.

She confirms the step-up in a dialog in the web client or at a prompt in the CLI. Enterprise-managed step-up needs no confirmation.